**`max_jwt_lifetime_seconds` on a federation issuer**

`max_jwt_lifetime_seconds` sets the largest allowed spread between the `iat` and `exp` claims of assertions from a Claude API federation issuer, a registered external OIDC identity provider. The value ranges from 1 to 176400 seconds, which is up to 49 hours. Assertions must carry both `iat` and `exp`, and one with a missing `iat` is rejected. The beta Update Federation Issuer endpoint takes it as an optional number, for example one hour:

```json
{"max_jwt_lifetime_seconds": 3600}
```